**Runner shows 50/50 green, but six of those needed a second try. What score do I report?**

Under the default rule in the `/claude-api hillclimb` flow, 44 of 50. Hill-climbing, which means improving a Claude-powered app round by round against a fixed eval, scores strict per attempt when the eval runner retries failed cases: a case that passed only on retry is recorded as a fail. Those six therefore count against you. The rule is a default and not a prohibition. As the app's developer, you can decide on different treatment, but unless you make that decision, strict scoring applies. Make sure the six extra attempts also appear in your cost accounting.